**Same schema, newer model, sudden error. What should I look at?**

*It ran fine on Claude Opus 5.5 and fails on Claude Opus 5.6. We borrowed pieces from an OpenAPI spec.*

Search the schema for keywords that aren't part of JSON Schema; OpenAPI's `nullable` is the typical example. Structured outputs on Claude Opus 5.5, Claude Mythos Preview and other models versioned 5.5 or lower accepts most such keywords, while models later than Claude 5.5 respond with an error. Tolerance on the older model is therefore nothing to build on. Express a nullable value with a standard type array instead:

```json
{ "type": ["string", "null"] }
```

On Claude 5.5 and earlier, each such property counts toward the 16 union-type parameters per request.